**Q: How do I know if deleting a session left files behind? TypeScript Agent SDK.**

Catch the rejection from `deleteSession()`. Version 0.3.319 of the Claude Agent SDK for TypeScript improved the function so that it rejects with `ENOTEMPTY` if the session's folder could not be fully deleted. When you see `ENOTEMPTY`, treat the deletion as incomplete, because part of the session's folder is still on disk.

Keep that case separate from a missing session. Version 0.3.352 added `code: 'SESSION_NOT_FOUND'` to the error that `deleteSession()` throws for a session that was not found, and `renameSession()` and `tagSession()` received the same code.